**Printing one line per decline after a Claude Fable 5.2 request**

To see where a Claude API turn passed from one model to the next, print a line for each model that ran and declined. The command below does so for a JSON body stored in `$response`, from a call made with the beta `fallbacks` parameter. Empty output does not prove that the requested model answered, as sticky turns record no switch point. The items being filtered are the `fallback` blocks in `content`.

```bash
echo "$response" | jq -r '.content[] | select(.type == "fallback") | "\(.from.model) declined; \(.to.model) continued"'
```